**Revoke call returned 200 with an empty list. Did it work?**

*Calling the Claude Platform OAuth revocation endpoint. I assumed 200 meant a connection was ended.*

The status alone doesn't tell you that, so read the body. In Claude Platform OAuth (beta), `https://auth.claude.com/v1/oauth/revoke` answers HTTP 200 and lists the connections your request ended:

```json
{
  "revoked_connection_ids": ["ocon_01HV9Z"]
}
```

An empty `revoked_connection_ids` means this request ended no connection. There are three possible causes: the token or ID is unknown or belongs to a different app, the connection was already over, or a token was ended without its connection ending. The response gives no indication of which one applies, so your code can't tell them apart from it.